After a teammate reorganized the test folder for a pet-care Q&A app, the eval script still starts without complaint. The developer has no way to see, before paying for the run, whether it picked up the 80 agreed questions or some other number.

Eval hill-climbing (`/claude-api hillclimb`), the loop of changing a Claude-powered app and re-running a fixed eval, closes this gap before each full pass. The runner prints the scope it actually resolved:

```
case count × reps × model × estimated cost
```

Reps are the repetitions per case. That line is compared with the plan the user approved before the loop began.

The rule on case count is strict. A dry run that resolves a different case count than the plan is a stop, not a warning. If the pet-care runner reports 74 cases or 95, the pass does not start.